**Q: I'm in law school and also work at our clinic. Are any of Anthropic's legal plugins for Claude useful to me? And what is Legal Builder Hub?**

Two of Anthropic's 12 practice-area plugins match those roles. Law Student provides Socratic drilling, case briefs, IRAC (issue, rule, application, conclusion) grading and bar preparation with jurisdiction-specific distinctions. Legal Clinic manages client intake, deadline tracking, case memos and the supervisor review queue. Legal Builder Hub does a different job: it finds and installs community-built legal skills from public registries. Skills are reusable instructions for Claude. On every install and every update, Legal Builder Hub runs a security review, a license check and a freshness check.